**First day with the Anthropic Python SDK: smallest program that shows words appearing?**

*I'm demoing Claude Opus 5.6 to my class tomorrow and want the reply to show up gradually on the projector.*

Create a client, open `client.messages.stream(...)` in a `with` block, and iterate over `stream.text_stream`, which gives you the text as it arrives:

```python
import anthropic

client = anthropic.Anthropic()

with client.messages.stream(
    max_tokens=1024,
    messages=[{"role": "user", "content": "Hello"}],
    model="claude-opus-5-6",
) as stream:
    for text in stream.text_stream:
        print(text, end="", flush=True)
```

The request names the model `claude-opus-5-6`, sets `max_tokens` to 1024, and sends one user message. Keep the loop inside the `with` block. In the `print` call, `end=""` stops Python from adding a newline after each piece, and `flush=True` writes each piece out right away.